**All the Managed Agents environment examples I find are Python with snake_case. What do I type in C#?**

For Claude Managed Agents (beta) environments, C# capitalizes the field names: `Name`, `Packages`, `Networking`, `AllowedHosts` and `AllowPackageManagers`. Go uses those same five spellings. Java and PHP write two of them in camelCase, `allowedHosts` and `allowPackageManagers`.

Watch the flag that Python calls `allow_mcp_servers`, which allows access to the agent's MCP server endpoints under `limited` networking. No two of these four SDKs spell it alike:

| SDK | Name |
| --- | --- |
| C# | `AllowMcpServers` |
| Go | `AllowMCPServers` |
| Java | `allowMcpServers` |
| PHP | `allowMCPServers` |

In your C# code, that means `AllowMcpServers`, with only the M of `Mcp` in uppercase.